**How can an organization hand the same MCP servers to every Claude Code user?**

Use the `managedMcpServers` managed setting, added in Claude Code 2.1.259. It lets an organization provide MCP servers that connect over HTTP or SSE to all of its users. Each entry takes the same shape as an entry in `.mcp.json`, so the format is familiar if you have configured servers in that file.

One limit applies: any entry that names a command to run is skipped. The setting is for HTTP/SSE servers, so listing a command-launched server there will not deliver it to users.